**Q: I like editing files by hand. What line format should I follow so my entries match what the productivity plugin's task skill uses?**

The task-management skill in Anthropic's productivity plugin defines two line shapes for `TASKS.md`, the shared task file that you and Claude both edit:

```markdown
- [ ] **Task title** - context, for whom, due date
- [x] ~~Task~~ (date)
```

The first is an open task: an empty checkbox, the title in bold, then a hyphen followed by context, who the task is for and the due date. Additional details go in sub-bullets under the task. The second is a completed task: the box holds an `x`, the text is struck through with double tildes, and the date follows in parentheses.